**At what point in a streamed Claude tool conversation can I still veto a tool call? TypeScript SDK.**

The veto point is the body of the outer loop. With `client.beta.messages.toolRunner` (beta namespace) and `stream: true`, each pass of `for await (const messageStream of runner)` is one turn. Once the turn's events are consumed, `await messageStream.finalMessage()` gives you the complete message, and the runner has not yet executed that turn's tools. A `break` or `throw` placed right after that line leaves the loop first.

```typescript
for await (const messageStream of runner) {
  for await (const event of messageStream) {
    // print deltas
  }
  const message = await messageStream.finalMessage();
  if (message.stop_reason === "refusal") break; // tools do not run
}
```

Put the other `stop_reason` checks in the same spot, such as a tool call cut off by `max_tokens`.